**I'm adding a second workspace to our CMEK key on Claude Platform on AWS. Can I swap the old compartment ID for the new one, since the first workspace is already attached?**

No, add the new ID and keep the old one. When the AWS KMS policy for a customer-managed encryption key (CMEK) lists workspaces, each list has to include every workspace the key is already attached to. With compartment IDs, the entry holds both:

```json
"StringEquals": {
  "kms:EncryptionContext:anthropic:compartment_uuid": ["<EXISTING_COMPARTMENT_UUID>", "<NEW_COMPARTMENT_UUID>"]
}
```

The rule covers workspace ARN lists as well. If your policy puts arrays of full workspace ARNs in `aws:SourceArn`, the array in each of the two service principal statements must name all attached workspaces.